Marketing, sales, and go-to-market work can be based on what real buyers said, and one plugin in the Claude marketplace on claude.com is listed for that purpose. It uses three kinds of material that the user has in GetWhys, namely interviews, personas, and messaging frameworks. The plugin carries the name GetWhys, and its marketplace page offers an "Add to Claude" button.